A spreadsheet tally alarms the developer of a film-production scheduling tool. Three agents share one session, each lists 200 packaged procedures, and 600 looks like too many. But 150 of those procedures appear on all three lists, and each agent has just 50 of its own.

The packages are skills in Claude Managed Agents (beta), and the ceiling is 500 skills per session. It is not a per-agent allowance. The count is the deduplicated set across every agent in the session, so in a multiagent session a skill that several agents list is counted once.

Here the total is 150 shared skills plus three groups of 50, or 300, which fits. Three agents with 200 entirely different skills each would exceed the limit. Staying under 500 is still not free, since mounting more skills lengthens the time the session's sandbox takes to start.